**Which calls can finish later in a request with mixed tools**

An agent built on the Claude Messages API might combine a 4-minute custom `run_tests` tool with tools of other kinds. The direct call to `run_tests` can get a running result now and its outcome later, which is the async tools feature. That two-step answer isn't available for a server tool call, an MCP connector call, or a call that Claude's code makes through programmatic tool calling. Mixing them in one request is supported, provided the application follows the rules on what to send beside those calls.